Priya points Claude Code at another vendor's model, one that holds less conversation than a million tokens. Midway through a long refactor, every message she sends comes back as a failure.

The cause is a change in Claude Code 2.1.323 (November 12, 2026). For a model ID that it doesn't recognize, Claude Code used to assume a context window (how much conversation the model can hold) of 200K. That release raised the assumption to 1M. Sessions on other vendors' models with a smaller window can therefore fail every turn once they are full, until `/clear` is run.

Priya runs `/clear` to recover. For later sessions she keeps the 200K assumption by setting a variable before they fill:

```bash
export CLAUDE_CODE_DISABLE_1M_CONTEXT=1
claude
```

To compact the conversation earlier, she can also use `/autocompact`.